TOKEN_INVALID and UNDEFINED are the two Zoom Cobrowse SDK errors that the zoom-cobrowse-sdk skill places outside its session and PIN categories. The skill, part of the partner-built Zoom plugin in anthropics/knowledge-work-plugins, lists TOKEN_INVALID as an auth error with code 2001. It lists UNDEFINED as a service error with code 9999. Each is the only entry in its category in the skill's lookup.